TAMKO Building Products initially built its data connections for Claude one plant at a time. It became clear that this approach would take too long, because the roofing maker's plants have so much in common, so TAMKO built six shared connections for the whole company instead. CEO David Humphreys described the result this way: "When AI knows your plants, you stop telling it what to do. It starts telling you."